**Q: I get the case where a user asks for my plugin agent outright. Can you show me concrete cases where nobody asks directly?**

The triggering guide in the agent-development skill of Anthropic's plugin-dev plugin gives one example for each of its three non-explicit trigger types. For proactive triggering, the assistant has just authored database access code and should check for SQL injection and other database-layer risks before declaring the task done. For an implicit request, the user describes existing code as confusing or hard to follow, and that complaint is treated as a request to refactor for readability. For a tool-usage pattern, the assistant has just made multiple edits to test files, and the agent verifies that the edited tests still meet quality and coverage standards before continuing.